The upgrade from `code_execution_20250522`, the legacy Python-only version of Claude's code execution tool, changes one line of the Claude API request:

```diff
- "type": "code_execution_20250522"
+ "type": "code_execution_20250825"
```

A second step applies to applications that parse responses programmatically. After the edit, the API stops sending the earlier blocks for Python execution and sends new response types for Bash and file operations, so the response handling needs a review.